**Q: I gave our Claude Tag "Channel managers" role an extra permission on the Roles page, and now Add managers refuses to add or remove anyone. How do I fix it?**

Set the role's permissions back to exactly **Claude Tag channel setup**. The group and its members are kept, so nobody needs re-adding.

The channel manager role, an Enterprise plan custom role for setting up Claude in a Slack channel, must stay as it was created: assigned to its channel, with **Claude Tag channel setup** as its only permission. Once its permissions change, the channel's **Add managers** list stops recognizing the role and refuses to add or remove managers, with a notice pointing to the Roles page. To give managers any other permission, create a separate role for it.